Session reservations in Zoom Events have three API endpoints, for listing, adding and deleting, and the partner-built Zoom plugin's granular OAuth scopes reference gives one base scope for each. That plugin lives in Anthropic's knowledge-work-plugins GitHub repository. The scopes appear below in the order list, add, delete, and every one of them is also listed with an `:admin` suffix.

```
zoom_events:read:list_session_reservations
zoom_events:write:session_reservations
zoom_events:delete:session_reservations
```